**Q: Is there a push notification when a customer's Enterprise Frontier Safeguards approval might have changed, and do I have to apply for it?**

Yes, organization webhooks provide one. You can subscribe an endpoint in either of two ways:

- In the Claude Console, subscribe it to **Program status updated**.
- With the API, include `user_profile.program_status_updated` in `enabled_events`. That field is `enabledEvents` in Java and PHP, and `EnabledEvents` in C# and Go.

Organization webhooks exist only on Claude Platform. As for applying, an organization already approved to offer Enterprise Frontier Safeguards (EFS) usually has no access request to make.

The event misses some changes, so continue retrieving each customer's user profile on a schedule and reading `programs.efs`.